**Writing the executor for Claude's desktop calls. Is a switch on the tool name all it takes?**

Switch on two fields: the member `name` together with `toolset_name`. For the `computer_toolset_20260801` toolset on the Messages API, the executor walks through every `tool_use` block in the response, in order. For each one it picks the handler from that pair and performs the action, using the block's `input`, on your own container or virtual machine. Take this block:

```json
{
  "type": "tool_use",
  "id": "toolu_01WkoTUvSHDzTBu2xnGk8Ep8",
  "name": "left_click",
  "toolset_name": "computer",
  "input": { "coordinate": [512, 742] }
}
```

The pair `computer` and `left_click` selects your click handler, which clicks at `[512, 742]` in your environment. Claude has no direct connection to that environment. If you would rather not build the handling yourself, the Python and TypeScript SDKs have a computer toolset class, in beta.